**Troubleshooting: the `for await` loop over a streaming Claude tool runner rejects**

**Symptom.** In TypeScript, you iterate `client.beta.messages.toolRunner` (the beta helper that runs tools for you) with `stream: true` and tools that set `eager_input_streaming: true`. Partway through a tool call the loop throws, and the error is not an `Anthropic.APIError`.

**Likely cause.** The streamed tool input was JSON that the SDK could not parse at all. This differs from input that parses but has missing or mistyped fields. For a `betaZodTool` tool, Zod validation catches that milder case before `run` is called.

**A fix that does not work.** Replying with an `is_error` tool result is impossible. The `tool_use` block never completed, which leaves no `tool_use_id` to answer.

**The fix.** Wrap the loop, rethrow API errors, and re-issue the turn on a fresh runner built from `runner.params`. Cap consecutive failures so the retry cannot spin forever. Declare `runner` with `let` so it can be replaced:

```typescript
for (let attempt = 0; ; attempt++) {
  try {
    for await (const messageStream of runner) {
      const message = await messageStream.finalMessage();
      attempt = 0; // the turn completed
      // check message.stop_reason here
    }
    break;
  } catch (err) {
    if (err instanceof Anthropic.APIError || attempt >= 2) throw err;
    runner = client.beta.messages.toolRunner({ ...runner.params });
  }
}
```

A new runner is required because a consumed one cannot be iterated again. `runner.params` holds the conversation so far, so completed tool calls are not repeated.

**Do not confuse this with a pause.** A turn ending in `stop_reason` `pause_turn` is not this failure. From `@anthropic-ai/sdk` 0.121.0 the runner resumes such a turn itself.